**Stopping something that was started by mistake**

Priya maintains a Rust backend that creates records through Claude Platform's beta API. A teammate started one with the wrong input, and Priya searched for a way to edit or erase it. The records are dreams, which the Anthropic Rust SDK handles through `client.beta().dreams()`, a beta resource with five methods. None of them updates or deletes a dream, so her choices are `cancel` or `archive`.

- `create(DreamCreateParams)` sends `POST /v1/dreams`.
- `retrieve(DreamRetrieveParams)` sends `GET /v1/dreams/{dream_id}`.
- `list(DreamListParams)` sends `GET /v1/dreams`.
- `archive(DreamArchiveParams)` sends `POST /v1/dreams/{dream_id}/archive`.
- `cancel(DreamCancelParams)` sends `POST /v1/dreams/{dream_id}/cancel`.

Awaiting `list` gives `Page<BetaDream>`, a page of dreams. Awaiting any of the other four, including `cancel`, gives a single `BetaDream`.

```rust
// params is a DreamCancelParams; awaiting yields BetaDream
client.beta().dreams().cancel(params).await
```